# Tool-Related Hook Inputs in the TypeScript Agent SDK

A hook is a callback that the TypeScript Agent SDK (`@anthropic-ai/claude-agent-sdk`) invokes at a named event. Each event has its own input type, which extends `BaseHookInput` and is identified by a `hook_event_name` value.

The `PostToolBatch` event covers a group of tool calls rather than a single one. It fires one time, when every call in the batch has resolved and before the next request goes to the model. Its input, `PostToolBatchHookInput`, holds an array named `tool_calls`:

```typescript
type PostToolBatchToolCall = {
  tool_name: string;
  tool_input: unknown;
  tool_use_id: string;
  tool_response?: unknown;
};
```

The `tool_response` field is optional on these entries. It also holds different data from the field of the same name on `PostToolUseHookInput`. A batch entry carries the serialized `tool_result` content, while `PostToolUseHookInput` provides a structured `Output` object, and the two shapes do not match.

A denied tool call is described by `PermissionDeniedHookInput`, whose `hook_event_name` is `"PermissionDenied"`. It identifies the call with `tool_name`, `tool_input` and `tool_use_id`, and adds a `reason` string. When the tool belongs to an MCP server, the input also includes `mcp_server`, typed as `McpServerProvenance`. That optional field requires Agent SDK v0.3.274 or later.

`NotificationHookInput`, with `hook_event_name` set to `"Notification"`, declares no tool fields. It supplies two required strings, `message` and `notification_type`, and may supply a `title`. A handler that shares logging code across these three events therefore cannot read `tool_name` from the top level of every input: it sits at the top level for `PermissionDenied`, inside each `tool_calls` entry for `PostToolBatch`, and nowhere for `Notification`.